**Four tasks whose spelling changes between `anthropic` 0.x and 1.x**

Streaming a parsed call, compacting, sending raw bytes and testing an object's stream type are each written differently in version 1.x of Anthropic's Python SDK, and the 0.x forms break. Type tests need a new target wherever `isinstance` was checked against `Stream`. A bytes payload uses `content=` instead of `body=`. Compaction moves to the server side, which ends the use of `compaction_control`. Streaming no longer goes through `parse(stream=)`, and the method to call is `messages.stream()`.